**Isn't a task budget just `max_tokens` under another name?**

No. Both count tokens on the Claude API, but they differ in scope and in who acts on them. `max_tokens` is a stop: it applies to one response, the API enforces it, and the model can't see it. A task budget is a signal: it runs across the whole agent loop, shared by every request, and the model sees it and paces itself to it, while nothing enforces it. Use `max_tokens` for a hard ceiling on a single response, and a task budget when the model should plan its token spending over a multi-call task.